An organization using the Claude API can be stopped for two separate reasons. If its monthly bill for API usage has reached the maximum allowed, the control at work is a spend limit. If it has sent more requests than are permitted over a defined stretch of time, it has run into a rate limit. Those are the only two types of limits, one governing cost and the other governing request count.